**Blocking runner pods that miss the egress label**

The egress policy for Claude Code self-hosted runners in Kubernetes selects pods labeled `egress: agent-proxy`, so unlabeled pods need a second policy. It uses an empty selector and covers both directions in the `claude-runners` namespace:

```yaml
spec:
  podSelector: {}
  policyTypes: [Ingress, Egress]
```

An orchestrator, Agent Proxy pod, or other workload left in that namespace loses DNS, the Kubernetes API, and the Anthropic API, so relocate them beforehand. The NetworkPolicy (`networking.k8s.io/v1`) is named `claude-runner-default-deny`, and it belongs to the Kubernetes setup for the public beta Agent Proxy.